**Timing gap between an event and its covering checkpoint**

An Access Transparency event can be served slightly ahead of the signed checkpoint that covers its position in the transparency log (beta). The gap closes soon, and waiting briefly before asking again is the right response. Only when a day has passed with the proof still missing is the event an anomaly worth escalating to Anthropic. During the gap, the symptom is a `404` response to the event's inclusion proof request.